**Advisor tool**

The advisor tool in the Claude API lets one model consult another in the middle of generation. The model that does the consulting is the executor, which is the faster of the two. The model that it consults is the advisor, which has higher intelligence. The advisor tool is a server tool, so it runs on Anthropic's infrastructure and requires no handler code in your application.